Preview fragments in Claude Managed Agents event deltas (beta) must be tracked by event and by content block. One way, valid in every language, is to store them temporarily under the key `(event_id, index)` and reconcile that map per model request against the buffered `agent.message`, which is the record. A client with no custom needs can hand the `index` tracking (spelled `Index` in Go and C#) to the accumulator helper, included in each SDK that supports the feature.